To log where a refused request changed hands and which Claude model finally replied, an app can read the response alone. The reported model is the one that produced the answer, and each handover is marked inside the response. This holds whether the API did the retry (server-side fallback) or the SDK's beta middleware did (client-side fallback), with certain differences between them. The markers are called `fallback` blocks.